A library-catalog vendor groups accounts into families: a publishing house with its audiobook subsidiary, a county with its archives agency. To save time, the developer wants to look up only the top of each family in Anthropic's file and copy the result down.

Copying down isn't allowed by default. On Anthropic's eligibility list for zero data retention (ZDR) on Claude Platform, a match on a parent doesn't cover related entities unless Anthropic confirms it in writing. Each legal entity gets a separate check, and that includes subsidiaries and government agencies.

So the loop runs over legal entities instead of families. The audiobook subsidiary and the archives agency are each compared by their own legal name and primary domain, and each needs a direct agreement with the vendor to be eligible. The vendor records the list version's ID, the date and the result for every one.